**"blocked by the network egress proxy" in Claude Tag**

"blocked by the network egress proxy" is a message from Claude's built-in fetch tool when a Claude Tag session runs in an Anthropic-hosted environment. Adding a domain entry doesn't clear it, and neither does adding a connector. The fix is to give the Slack channel an environment that allows the host. Run the test in a new thread, where the fetch that failed succeeds if the change worked.